**I figured removing a user from a Claude Enterprise group would succeed quietly even if they weren't in it. Instead my script got errors. What's the actual behavior?**

The Admin API reports that case as an error. `DELETE /v1/organizations/rbac_groups/{rbac_group_id}/members/{user_id}` returns 404 when the user is not a member of the group, so repeating a removal that already succeeded gives you a 404.

A 400 has a different cause. The endpoint returns it for groups with `source_type: "scim"`, which your identity provider provisioned. Membership of those groups is managed in the identity provider, so remove the person there. Groups with `source_type: "direct"`, created in claude.ai organization settings or through the API, do support removal through this endpoint.